**I've been assuming Access Transparency applies to our Claude calls on Google Cloud. That's right, isn't it?**

That assumption is wrong for the Google managed offering. Requests that you send to Claude Models on Google Cloud (Google managed) fall outside Access Transparency, so don't count on it for that traffic. The point comes up when teams set up Enterprise Frontier Safeguards (EFS), the beta feature on Google Cloud's Agent Platform that stores encrypted copies of covered prompts and responses in Cloud Storage buckets in your project. When you plan an EFS setup there, treat those Claude requests as not covered by Access Transparency.